`.claude/multi-agent-swarm.local.md` is the Agent State File template in the examples of the plugin-settings skill, part of the plugin-dev toolkit for Claude Code plugins. Its YAML frontmatter records an agent's state:

```markdown
---
agent_name: database-implementation
task_number: 4.2
pr_number: 5678
coordinator_session: team-leader
enabled: true
dependencies: ["Task 3.5", "Task 4.1"]
additional_instructions: "Use PostgreSQL, not MySQL"
---
```

The markdown body beneath holds the task assignment, titled "Task Assignment: Database Schema Implementation" in the sample and divided into sections named Requirements, Success Criteria and Coordination.